**Q: `/v1/agents` is just where my agent definitions live, right? I'd expect it to sit outside the Managed Agents data-handling rules.**

It sits inside them. The Claude Managed Agents (beta) data-handling status names three applicable endpoints:

- `/v1/agents`
- `/v1/sessions`
- `/v1/environments`

All three share one status. They are not eligible for HIPAA, and they are not eligible for zero data retention (ZDR). The only ZDR exception is self-hosted Managed Agents under Legacy ZDR, and the HIPAA status covers every Managed Agents sub-feature. A request to `/v1/agents` is therefore treated the same way as a request that creates an environment or starts a session.